**Viewing OAuth details for an MCP server from the terminal interface**

Someone working in the MCP Inspector TUI rather than the browser can still see a Model Context Protocol server's authorization status, how the client was registered, its client ID, the scopes granted, and the access token. Pressing `a` brings up the **Auth** tab, which mirrors the web client's Connection Info panel field for field and also clears OAuth state just as the web client does.